"Aggregation matches the question" is a grader-design check in the audit checklist of the eval-audit-and-sweep skill, part of Anthropic's cwc-workshops GitHub repository. It has Claude look at how an eval's per-item scores roll up into a headline number. The checklist treats averaging as the right default when the goal is "typical-case quality." For behaviours that are rare or high-stakes, with safety violations, data deletion and irreversible actions as its examples, it says a fail-on-any-occurrence or worst-case aggregate often reflects what matters better.